Setting a price, signing a document and choosing what goes to the accountant are decisions that belong to a business owner and their professionals, even when Claude has done the groundwork. Claude's part is to get the work ready and present its findings for review. This division of responsibility applies across the Claude for Small Business plugin, including skills like /close-month and /plan-payroll.